For a farm machinery cooperative, a developer is porting a tractor maintenance helper to Managed Agents on Claude Platform. His retrieval function returns service bulletin excerpts with only a type, source, title and text, and the interface mock-up shows a clickable reference under every reply.

Both parts need changes. The excerpts are `search_result` blocks, the format for handing Claude retrieved content with its origin. In Managed Agents, each block must include the `citations` field with `enabled` set to `true`, so the function has to add it before returning the blocks in a tool result such as a `user.custom_tool_result` event:

```json
{
  "type": "search_result",
  "source": "https://example.com/bulletins/hydraulics",
  "title": "Hydraulic Filter Interval",
  "content": [{ "type": "text", "text": "Replace the filter at each seasonal service." }],
  "citations": { "enabled": true }
}
```

Setting the flag doesn't put references in the replies: `agent.message` events don't include citations. The clickable references can't be read from those events. In the Messages API, citations appear on the text blocks that draw on the search results.